Input to an MCP tool should be validated at runtime against properly constrained schemas whose error messages describe the problem, and any error that comes back should be clear, actionable and educational. A tool's description should spell out its input and output types, give examples of return values and document the schema completely. The Node/TypeScript guide in Anthropic's mcp-builder skill, written for existing projects on `@modelcontextprotocol/sdk` v1, lists these under "Implementation Quality" and assigns the validation to Zod schemas with `.strict()`.

```typescript
z.object({
  query: z.string()
    .min(2, "Query must be at least 2 characters")
    .max(200, "Query must not exceed 200 characters"),
  limit: z.number().int().min(1).max(100).default(20)
}).strict();
```